While a training deck is being generated, a restaurant operations manager thinks of three more changes. He jots them on a napkin and watches the screen, assuming he has to hold them until the current job ends.

In Claude Design, Anthropic's beta tool for making visual work with Claude, he can send them right away. Nate Parrott, a product designer at Anthropic, lists "Keep working alongside Claude" among the best practices in his July 24, 2026 article. You don't have to wait for Claude to deliver a finished result before prompting new changes or tasks, he writes. There are two ways to do it: queue up multiple messages at once, or keep talking while Claude is still working on the previous turn. The manager can type each of his three changes as it occurs to him and skip the napkin.